# Converting a blocking `run_build` tool to Claude async tools

Suppose a Python agent on the Claude Messages API has a `run_build` tool that blocks for minutes, and Claude gets none of the turn's results until it returns. Async tools let you answer immediately and report the outcome later. No extra beta header is required, and the definition of `run_build` stays as it is.

**1. Add the wait tool.** Claude calls it when it has nothing to do or say until a result arrives.

```python
tools.append({"type": "wait_20261101", "name": "wait", "max_wait_seconds": 600})
```

The API passes the 600 on to Claude. Cutting a wait off at that point is your application's job.

**2. Submit the work instead of running it inline.**

```python
executor = futures.ThreadPoolExecutor()
running = {}  # by tool_use id

def start_build(tool_use_id, tool_input):
    target = tool_input.get("target")
    if not isinstance(target, str):
        return {"type": "tool_result", "tool_use_id": tool_use_id,
                "content": "Missing input: target", "status": "failed"}
    running[tool_use_id] = executor.submit(run_build, target)
    return {"type": "tool_result", "tool_use_id": tool_use_id,
            "content": f"Started the build of {target}. It is still running.",
            "status": "running"}
```

Leave your quick tools alone: they still execute inline and return a final result.

**3. Check before you start.** If the tool is risky, compare its approval and its values with your own records ahead of the `submit` line.

**4. Turn problems into results.** A missing input, a tool name you don't recognize, and an exception from a tool each become a `tool_result` with `"status": "failed"`. An exception that escapes at this stage would discard Claude's response along with any late results you had already collected.

**5. Treat the build log as untrusted text.** Label its origin and replace `<` with `&lt;` and `>` with `&gt;`. Do the same in an error message that quotes the log.